**My EFS bucket passed Test setup last week, so why was it refused when I picked it for a workspace and saved? I thought passing was final.**

Anthropic runs the **Test setup** checks again on the first save after you select the bucket for a workspace, and the Claude Console shows failed ones in a dialog. With Enterprise Frontier Safeguards (EFS, in beta) storage on Amazon S3, a refusal can have two explanations. Something may have changed after the pass: a bucket setting, its KMS key, an IAM role, or an AWS organization policy. Alternatively, another Anthropic organization has used part of the setup, or the AWS account itself if your roles have fixed names such as `anthropic-efs-ingest`.